**Our gateway credential is already configured in Claude Desktop on 3P, so I assume Claude Code inherits it even when our launcher starts the session?**

It doesn't. When a corporate launcher starts Claude Code for a Code session, the provider and endpoint still come from Claude Desktop's configuration, but Claude Desktop hands over no inference credential and no `inferenceCustomHeaders`.

The launcher therefore has to set a credential in Claude Code's environment. For a gateway, that can be `ANTHROPIC_AUTH_TOKEN`; for another provider, use the variable that the provider's credential uses. It also has to deal with the address: either pass along the `ANTHROPIC_BASE_URL` value it receives, or set your gateway's address in its place.